**List Workspace Members and Create Workspace Member**

List Workspace Members and Create Workspace Member are Claude API Organization endpoints that share the `/members` path beneath a workspace. List Workspace Members, called with `GET`, lists the members of the workspace named by `workspace_id`. Create Workspace Member, called with `POST` on the same path, creates a workspace member. No user ID appears in either path.

```
GET  /v1/organizations/workspaces/{workspace_id}/members
POST /v1/organizations/workspaces/{workspace_id}/members
```